The newsroom app that Tomás maintains uses Claude to suggest headlines, tag articles and shorten wire copy. Editors have complained only about headlines, so he already knows what needs a score and would rather not be asked from scratch.

He can say so when he starts `/claude-api build-eval`, the command that interviews a developer and produces a runnable eval (inputs, a runner and a grader):

```
/claude-api build-eval headline suggestions
```

An argument passed to the command is treated as the answer to the interview's first question, which is what the user wants to measure. The interview confirms that answer with him instead of posing the open question. Naming a single feature also suits the rule of one flow per eval, because tagging and shortening need different inputs and different grading. The later sign-offs on inputs and grading method still require his clear yes.